Daniel prepares board slides for a subscription meal-kit company. A number without context once embarrassed him: nobody could say what it measured or where it came from. Now he checks what any new tool tells him about its figures.

His marketing team uses the Lifesight connector, which links Claude to the Lifesight marketing measurement platform. According to Lifesight's listing in the Claude marketplace, results from the connector include units and provenance, meaning where a figure originates. The listing also says unavailable data and limitations are clearly identified.

Those are the two things Daniel was missing last time. When he asks Claude about channel contributions or a forecast through the connector, Lifesight's stated behavior is that the results carry their units and origin, and that gaps are marked. He can carry those details onto his slides.